In her first week on an operations desk, a new analyst is handed a mismatch between the general ledger and the subledger and doesn't know where to begin looking. The break-trace skill in the GL Reconciler plugin, from Anthropic's anthropics/financial-services repository, lays out a three-step trace path that Claude follows for such a break.

1. Pull the GL (general ledger) side: fetch the journal entry or posting behind the GL line through the internal-gl MCP.
2. Pull the subledger side: fetch the matching transaction through the subledger MCP.
3. Diff the attributes of the two records.

The first two steps gather the originating record from each side so that the third has something to compare. The comparison matters because the attribute that differs is usually the cause of the break.